A copywriter asked Claude to set up reusable instructions, and Claude saved them at once. He has not seen what was written and suspects it is longer than he needs.

What Claude saved is a skill, a folder containing a plain text file of instructions in markdown, and he can revise it in the same chat. He first asks to see it:

```
Show me the markdown instructions you wrote as they would appear if I opened the file.
```

Then he gives feedback:

```
Is all of this really necessary? What if we only kept the first rule and nothing else?
```

Once the shorter text looks right, he writes "Great, create the skill." Because a version was already saved, Claude should replace it with the trimmed one. If Claude can't save skills for him, he can request a step-by-step guide.